The "Add to memory" button submits a memory import in Claude. You paste the text exported from your previous AI provider into the import flow's text box and click the button. Claude then extracts key information and stores it as individual memory entries, which you can review in the memory panel. Memory imports are experimental and still in active development, and at this stage Claude may not always successfully incorporate imported memories.